**Claude Fable 5.1 cache reads and the timing of compaction**

A cache read on Claude Fable 5.1 is billed at $0.25 USD per million tokens, which is 2.5 percent of that model's input price. The figure is specific to this model, since cache read pricing differs by model. It matters for compaction, the shortening of a long conversation: compacting early to save cost can be the wrong trade-off between cost and intelligence. Experiment with later compaction points before settling on a threshold.